Choosing a model, setting a timeout or limit, or flipping a feature toggle through an environment variable generally works from the moment Claude Code starts, whichever settings file holds the value. Most other values from project and local files wait until the workspace is trusted. The early treatment doesn't extend to variables that `.claude/settings.json` and `.claude/settings.local.json` are barred from setting. Claude Code gives this startup handling to the `env` variables that it classifies as safe.